# Worked Example: From a Rough Outline to a Deck with the Zoho Show Plugin

Suppose a team lead has a rough outline for a project update and has the Zoho Show plugin connected to Claude. The plugin's Claude marketplace listing says that rough outlines can be turned into polished, shareable presentations, and that a user builds a deck simply by describing what is needed. The steps below pair each request with the plugin tools whose names match it.

**Step 1: Describe the deck.** The lead pastes the outline and explains what the presentation should cover. By the listing's account, slides, text, shapes, themes and layouts are put together inside the chat.

**Step 2: Add structured content.** The lead wants a chart of results, a flowchart of the team's process and a table of milestones. The plugin has a structured-content tool for each of the three:

```
createSdkPresentationSlideStructuredChart
createSdkPresentationSlideStructuredFlowchart
createSdkPresentationSlideStructuredTable
```

**Step 3: Add media.** A picture is wanted on the opening slide and an audio clip on the last. Two slide media tools correspond to these:

```
createSdkPresentationSlidePicture
createSdkPresentationSlideAudio
```

**Step 4: Refine one slide.** Refining individual slides is another capability that the listing claims. The lead asks for a heading to be reworded and then restyled, which lines up with the plugin's pair of slide text tools:

```
createSdkPresentationSlideTextEdit
createSdkPresentationSlideTextStyle
```